**SEP-2149: quarterly updates from MCP Working Groups**

SEP-2149, a Final Model Context Protocol (MCP) process proposal created 2025-01-15, has Working Groups report four times a year, at the end of January, April, July and October. An update covers progress against deliverables, blocked items and escalations, membership changes, upcoming priorities and resource needs. It takes the form of a document posted in the Working Group's GitHub Discussions category. Discussing it with the Core Maintainers in a core maintainer meeting is optional. The SEP captures the accepted design, without later changes.